**Q: If I ask a narrow question like a founding date in the Claude Cookbook multi-document agents setup, which tool is supposed to handle it?**

Specific factual lookups go to `vector_tool`. In the "Multi-document agents" notebook (Python with LlamaIndex, published March 2, 2024, LLM set to Claude Opus 5.5), every city has a `ReActAgent` with two tools. The `vector_tool` wraps a query engine over that city's `VectorStoreIndex`:

```python
QueryEngineTool(
    query_engine=vector_query_engine,
    metadata=ToolMetadata(
        name="vector_tool",
        description=(f"Useful for retrieving specific context from {wiki_title}"),
    ),
)
```

In the notebook's logged run, "Who and when was Houston founded?" was routed to the Houston agent, which called `vector_tool` and got back the founding date of August 30, 1836. The question "What is the population of Toronto?" took the same path through the Toronto agent.